An auction house wants Claude to read lots, place holds and edit catalog notes, all on one bidding service. The developer has begun writing down every URL path and wonders whether each HTTP method needs its own entry too.

Neither list is needed. A credential added through the Claude Tag API, which is in beta and limited to Claude Enterprise organizations, applies when Claude's request matches both its `allowed_hosts` and its `path_prefixes`. The request must use HTTPS on port 443, and any method qualifies.

An empty `path_prefixes` list matches every path on the allowed hosts, so these fields cover the whole service:

```json
{
  "allowed_hosts": ["bids.example.com"],
  "path_prefixes": []
}
```

Sending JSON `null` for `path_prefixes` stores the same empty list. If the developer later adds prefixes, a request must match one of them as well as the host.